**Precedence of `disableAllHooks`, `disableSkillShellExecution` and `skipWebFetchPreflight`**

`disableAllHooks`, `disableSkillShellExecution` and `"skipWebFetchPreflight": false` got a new precedence in Claude Code 2.1.353 (December 18, 2026). When placed in user settings, they won over a project's `.claude/settings.json`. They did not win over `settings.local.json`. For the third one, the release named the value `false` specifically:

```json
"skipWebFetchPreflight": false
```